Three assumptions would make code that reads Access Transparency events brittle: that the accessed content always has an ID, that it is always a message, and that a parent is always given. On an `anthropic_access` activity from the Compliance API Activity Feed, `id` can be null, `type` is only `message` today but may gain values, and `parent` stays `null` or missing until resources with parents are supported. All three sit in `resource_details`, as in `{ "type": "message", "id": "msg_1234ABCD" }`.